Sales dropped last week at a skincare brand, and its growth analyst has to explain the dip. The ad numbers sit in five different ad accounts, while store orders, email results, site traffic and search data live in four other tools. He wants to put one question to all of it.

The GoMarble plugin for Claude is described as doing this. According to its marketplace listing, it connects the ad platforms Meta, Google, TikTok, LinkedIn and Microsoft Ads with GA4, Shopify, Klaviyo and Search Console. Once these are connected, the listing says, the user can "ask what changed and why." The analyst would connect the brand's ad accounts together with its GA4, Shopify, Klaviyo and Search Console data through GoMarble, and then ask inside Claude what changed over the week and why it changed.